Getting no notifications during a long task does not mean that nothing has moved, because Claude records its steps by editing one message and edits do not notify anyone. A user who wants to hear from Claude along the way should ask in the request for a message at the bigger decision points, which then appears in the thread. Otherwise, newly ticked items show what has changed. This edited-in-place message is Claude Tag's progress checklist.